**Q: Claude Tag has done well on a few small things. Should I just hand it a whole project now?**

A: Extend trust a step at a time, and do it per kind of task. Start with tasks whose results you check. As you verify more of Claude's work and come to trust what it produces, scope it to larger pieces or projects that involve more continuous work and decision-making, and eventually to an ongoing job that Claude runs. Because trust grows per kind of task, good results on one type of work are a reason to expand that type first. At each step in Claude Tag, keep clear lines on which decisions come back to you.